Hana runs Claude Code on lab machines at a university physics group, with the sandbox turned on. One morning she wonders what happens if the sandbox fails to start on a machine with an odd configuration. She would rather see the program stop than carry on without the sandbox.

Claude Code 2.1.83 added a setting for exactly this case: `sandbox.failIfUnavailable`. With it, Claude Code exits with an error when the sandbox is enabled but cannot start, instead of running unsandboxed. The condition matters: the setting addresses the situation where sandboxing has been enabled and then fails to come up. For Hana, a misconfigured machine now produces a visible error she can investigate, and the session does not proceed outside the sandbox she asked for.